Repeating something you've done before is expected when an admin connects an AWS account for zero data retention (ZDR) on Amazon Bedrock. The sign-in to the chosen organization is redone despite an active browser session, and the account is linked again despite an existing link to that organization. If asked about the account's use, the admin picks **Customer use**. Only one action can be skipped in Anthropic's Verification Portal: when the company has accepted them already, there's no need to re-accept the **Platform Zero Data Retention terms**.